Not every unsupported OpenAI option slips through silently once a client is pointed at the Claude API. If a migrated request is refused, check five things. Does it ask for more than one completion (`n` must be 1)? Does it send both `temperature` and `top_p`? Does it request adaptive thinking with `{"type": "adaptive"}`? Does `response_format` use anything besides strict `json_schema`? Does a `user` turn contain an `input_audio` or `file` part? A yes to any of these explains the 400 error from Anthropic's OpenAI SDK compatibility layer.